Setting up a Claude apps gateway for a small robotics lab, Jonas is about to type a memorable phrase as the signing key, and he wonders how he will ever replace it.

The field is `jwt_secret` in the `session` block of `gateway.yaml`. That block shapes the bearer tokens the gateway mints after sign-in, and this required secret signs them using HS256. It needs at least 32 bytes of entropy, so Jonas generates one:

```bash
openssl rand -base64 32
```

The field accepts a single string, or an array for rotation. In an array, index 0 signs and all entries verify. Secrets shouldn't be written directly in the file, so he references environment variables:

```yaml
session:
  jwt_secret:
    - ${JWT_SECRET_NEW}
    - ${JWT_SECRET_OLD}
```

Here the new secret signs tokens, and both secrets verify them.